**Test plan: six edge cases for a user profiles client**

A client for Claude Platform user profiles, the records that identify end customers on inference requests, should be tested against stubbed responses for the cases below. The fields `enforcement_status` and `enforcement_actions` report restrictions and bans that Anthropic has opened.

1. **Ordinary delete.** Stub `DELETE /v1/user_profiles/{id}` to return the same ID with `"type": "user_profile_deleted"`. The client records success.

2. **Server error on delete, then `404`.** The client retries after the server error. It treats the `404` on the retry as success, since that means the first delete went through.

3. **Unknown status.** Return an `enforcement_status` other than `unrestricted`, `restricted` or `banned`. The client handles the profile as `restricted`.

4. **Unknown action values.** Put new values in one entry of `enforcement_actions`. The client reads an unrecognized `type` as `restriction`, an unrecognized `reason` as `unspecified`, and an unrecognized `action` as `null`.

5. **Status changes, timestamp doesn't.** Return two snapshots with an identical `updated_at`, the first `unrestricted` and the second `banned`. The client must notice the ban by comparing `enforcement_status` and `enforcement_actions` with the earlier values, because enforcement changes don't reliably update `updated_at`.

6. **Both fields absent.** Return a profile with neither enforcement field. The client points the operator to the `anthropic-beta` header. The `user-profiles-2026-09-04` beta, like any earlier user profiles beta, drops both fields and causes the `enforcement_status[]` list filter to return a `400`. A companion test confirms that the client's requests exclude the user profiles beta and still include any other betas.